**Moving forward and backward through organization members in the Claude API**

To step through a long list of organization members, a client names an object by its ID and asks for the page on one side of it. Asking for the results that come right after the object is done with `after_id`, and asking for those right before it is done with `before_id`. This is cursor pagination, the scheme used by the Claude API's List Users endpoint, `GET /v1/organizations/users`. The request below moves backward:

```bash
curl "https://api.anthropic.com/v1/organizations/users?before_id=user_01WxYzAbCdEfGhJkMnPqRsTu" \
    -H 'anthropic-version: 2026-10-21' \
    -H "Authorization: Bearer $ANTHROPIC_API_KEY"
```